**Syntax for `with_server.py` with one server?**

The helper `scripts/with_server.py`, bundled with the webapp-testing skill in Anthropic's anthropics/skills repository, takes a `--server` command and a `--port`. After those comes a bare `--`, followed by the command to run. The skill's single-server example is:

```bash
python scripts/with_server.py --server "npm run dev" --port 5173 -- python your_automation.py
```

Here `"npm run dev"` is the command that starts the server, `5173` is its port, and `python your_automation.py` runs the Playwright script. The skill tells Claude to run the helper with `--help` first to see its usage.